**What did Qualified Health's platform turn up in month one at UTMB?**

In its first month of deployment at the University of Texas Medical Branch (UTMB), the platform revealed that as many as a third of patients with heart failure had opportunities for improved optimization in guideline-directed medical therapy, meaning medication treatment that follows clinical guidelines. The figure comes from Anthropic's customer story on Qualified Health and the University of Texas System, and "as many as a third" is an upper figure rather than an exact count. Qualified Health built the platform with Claude Sonnet 4.5 to screen patient populations and identify people who qualify for proven, evidence-based interventions.